**Can I search a Claude conversation in VS Code? The find shortcut does nothing for me in the sidebar.**

Searching is supported in the Claude Code VS Code extension. Click in the chat panel first, then press `Cmd+F` on Mac or `Ctrl+F` on Windows or Linux.

The chat panel can be in an editor tab or in a sidebar, and the sidebar has two extra requirements for search. The **New Look** setting must be turned on, and the extension must be version 2.1.339 or later. Since your panel is in the sidebar, check both the setting and your version, then click inside the panel and try the shortcut again.